**Can I test Zoom Cobrowse over plain HTTP on my own machine, and still need HTTPS once it's deployed?**

Yes, that matches the rule. The Zoom Cobrowse SDK requires HTTPS, and the one exception is loopback or local development hosts, where plain HTTP works. Any other host, including the site your customers use, needs a secure connection. The zoom-cobrowse-sdk skill in the partner-built Zoom plugin, from Anthropic's knowledge-work-plugins repository, states this twice: once among the SDK's features as "HTTPS Required", and again under network requirements, where it says HTTP works on loopback or local development hosts only.